**Weird one. I pushed new instructions to our #support channel from a script on Friday, the response looked right, and today the channel has different text. Did the API drop my write?**

More likely, someone edited the setting afterward. A value written through the Claude Tag API (the beta that lets Claude Enterprise organizations configure Claude in Slack) isn't locked. People can change the same setting in claude.ai or in Slack, and whichever change comes later is the one that applies. A manual edit over the weekend would have replaced what your script stored.

If the script should be the main way these settings change, use Claude Tag read-only mode. It stops most manual changes rather than all of them, so some hand edits can still get through.